**I can't work out which of my tasks to hand to Claude Cowork. Could Claude tell me, based on what I've asked it before?**

Yes, Austin Lau, growth marketing lead at Anthropic, suggested exactly that in his June 2026 article on getting started with Claude Cowork. His advice for anyone still unsure what to hand off is to ask Claude. He wrote that Claude has memory and can search your past conversations, so you can ask it which tasks you do most often and which of them to try in Claude Cowork, the workspace in the Claude desktop app for delegating work that ends in a deliverable.